Questions about past Print.com purchases, whether about the details of one order or about the order history as a whole, can be put to Claude in plain conversation. The user gets this information without leaving the Claude chat. It is available through the Print.com connector for Claude, an integration that Print.com BV has listed on the Claude marketplace.